A data engineer at a university library logs every change to her automated agent jobs in a table. She is choosing columns and wants to know what comes back after she puts a job on hold.

The Claude API's Pause Deployment endpoint (`POST /v1/deployments/{deployment_id}/pause`, Managed Agents beta) returns the deployment object, which describes a configured instance of an agent. Anthropic's example response identifies it with `id` (prefixed `depl_`), `type` (`"deployment"`), `name` and `description`. What it runs and how is given by `agent`, `environment_id`, `vault_ids`, `resources`, `initial_events`, `schedule`, `budget` and `async_tools`. The remaining fields are `metadata`, `status`, `paused_reason`, `created_at`, `updated_at` and `archived_at`. In that example `paused_reason` and `archived_at` are `null`, so her columns for them should allow empty values.